**Why measuring ROI matters in an agentic coding rollout**

Anthropic's guide "Scaling agentic coding across your organization" gives its fourth chapter to measuring ROI, or return on investment. The chapter opens with a condition on pilots, the trial deployments that precede a broader rollout. In the guide's view, a pilot has an impact only if it drives value and highlights "the art of the possible." The guide adds that for most engineering leaders who want wider adoption of agentic coding, the top question to answer remains "how do we measure ROI?"

Counting lines of code is one possible answer, but the guide describes that count as "a notoriously spotty metric." It reports that teams are going beyond it and finding both quantitative and qualitative ways to quantify the impact of agentic coding. Six such ways are named:

1. Sprint throughput
2. Time-to-completion
3. Migration acceleration
4. Developer satisfaction surveys
5. Onboarding speed
6. Cross-team collaboration

The chapter closes by suggesting that the most compelling metric might be the simplest one. Its illustration is a before-and-after statement about a single piece of work: "This task used to take our team a week. Now one engineer completes it in half a day." Anthropic offers the sentence as an example of how such a result can be expressed, and it frames the point tentatively, saying that the simplest metric "might be" the most compelling.